The data-visualization skill, part of the Data Analyst plugin in Anthropic's anthropics/knowledge-work-plugins repository, rules out 3D charts entirely: its instruction is "Never", since they distort perception and add no information. Dual-axis charts get a milder warning. The skill says to use them cautiously because they can mislead by implying a correlation, and it requires both axes to be clearly labeled whenever such a chart is used.